**A plugin event on our Compliance API Activity Feed mentions a marketplace I can't find with the Claude Enterprise Plugins API. Does the feed use a different ID scheme?**

The scheme is the same. Plugin, version, and marketplace IDs in these events match the IDs that the Plugins API returns, so you need no translation step.

The feed can, however, name a marketplace that the API does not list. One example is a marketplace of plugins that Anthropic publishes. Such a marketplace can appear in an event and still be missing from this list:

```
GET /v1/organizations/plugin_marketplaces
```

Write your matching code to tolerate a marketplace ID with no counterpart in your inventory.